You find **Refresh** by opening an account on the **Linked accounts** page of Anthropic's Verification Portal. The button verifies a linked cloud account again and links its new Claude Platform organization to yours, a link that you can't undo yourself. It appears only on an AWS account or Google Cloud project that was linked with the steps in "Link a cloud account". An Azure subscription has no such button.